**I've never written JSON Schema and would rather not start. Does that rule out structured responses from Claude?**

It doesn't. JSON outputs on the Claude API accept a description of the structure either as a JSON schema or as a type in your own programming language. With a type, an SDK helper sets the `output_config.format` request field for you and parses Claude's response back into that type. In the Python SDK, the type is a Pydantic model:

```python
from pydantic import BaseModel


class Book(BaseModel):
    title: str
    author: str
```

Pass it as `output_format=Book` to `client.messages.parse()`, and read the result from `response.parsed_output`. The TypeScript SDK does the same with a Zod schema wrapped in `zodOutputFormat()` and passed as `output_config.format`.